**Decision guide: keep Connector search on, or turn it off?**

**Connector search** is a toggle under **Settings > Capabilities** on claude.ai and in the Claude desktop app. It starts switched on, and it governs whether Claude searches the Connectors Directory, the catalog of MCP servers, for connectors to suggest.

*Leave it on if you want Claude to find apps for you.* Each directory entry is automatically eligible for Suggested Connectors, the recommendations shown in chat when a connector suits your task. In chat on Team and Enterprise plans, these come from connectors your organization has added.

*Leave it on if your only worry is advertising.* Claude takes no payment to recommend a connected app. The directory ranks by usage and has no sponsored rankings or paid placements.

*Leave it on if one repeated question is the annoyance.* Before using some connectors, including those for rides, music, and restaurant booking, Claude can list the ones that fit and wait for you to pick, even when one is already connected. Naming the connector, telling Claude to use it, or having used it earlier for that kind of request lets Claude skip the step. Claude can use your other connected connectors without asking you to choose.

*Turn it off if you want no suggestions.* Claude stops searching the directory, and new chats no longer ask you to choose a connector.

*Don't use it to disconnect anything.* Connectors stay connected while the toggle is off. Turning it back on brings suggestions back in new chats.